An artifact, in Anthropic's Claude, is anything that Claude makes for a user. It can be a design, an animation, a deck, a document, a dashboard, or a small interactive tool. The artifact opens beside the conversation. From there the user can edit it, come back to it later, and share it with a link.